**Q: I assume Claude can just read the relevant bits of the reference doc before redlining with the resume-generator demo's docx skill. The file's long, after all.**

That isn't allowed. Before implementing tracked changes, the docx skill in the resume-generator demo of anthropics/claude-agent-sdk-demos makes it mandatory to read all of `ooxml.md`, about 600 lines, from start to finish with no range limits. Claude is told to pay special attention to its "Document Library" and "Tracked Change Patterns" sections. Then it unpacks the Word file into a directory of XML:

```bash
python ooxml/scripts/unpack.py <file.docx> <dir>
```

The unpack script suggests an RSID, an identifier to use for the tracked changes, and Claude copies it for the editing scripts it writes next.